**Remove buttons for gateways and authorization servers in Claude Tag**

**Remove**, in a row of the **Gateways** table on Claude Tag's **Federated agent access** page, frees one of the 5 addresses an organization can register. For a gateway that's no longer used, clicking it in that gateway's row is all it takes. A row belonging to an authorization server needs two steps in order: click **Remove** in the server's row of the **Authorization servers** table first, and then remove the server's address from the **Gateways** table.